An operations engineer at a travel booking company, Dmitri, is asked which of the team's own Google Cloud KMS keys applies to requests that a batch job sends to Claude on Google Cloud's Agent Platform. The job names no user profile in its requests.

He finds the answer in the `cmek` field of the Claude API's beta Google-managed project data controls. CMEK stands for customer-managed encryption key, and this control holds the key in your Google Cloud KMS that is set for each region. It covers the project's requests that name no user profile, which includes his job, and requests that name a user profile with no key of its own for the project.

```http
GET /v1/organizations/providers/google/projects/123456789012/data_controls
anthropic-beta: google-managed-data-controls-2026-09-01
```

The organization must have proved that it owns the project.